"Ask for ten options, then remix" is one of Nate Parrott's best practices for Claude Design, Anthropic's beta tool for visual work. Parrott, a product designer at Anthropic, wrote on July 24, 2026 that most of the ten won't be good and that this is fine, since one or two will be. The next step is to combine the promising ones. His example follow-up prompt reads: "I like option B and a little of option D. Give me five riffs that smoosh those together."